**Q: We're about to test our Zoom Video SDK web app on phones for the first time. What tends to go wrong in mobile browsers, and how do people deal with the cameras?**

The troubleshooting guide in the Zoom plugin for Claude lists three issues for mobile browsers. Screen sharing is limited there, and the advice is to use a desktop for sharing. Performance issues can appear, and the suggested response is to lower the video quality. Camera switching is the third item, and on mobile it uses the `MobileVideoFacingMode` enum. A sensible first test pass covers those three areas: sharing, performance at your chosen quality level, and switching between cameras.